Sofia runs a market research desk and also sponsors a small web app project. She wants to know which jobs she can safely hand to separate AI agents without them tripping over each other.

Anthropic's article "Building multi-agent systems: When and how to use them" names three effective boundaries for splitting work:

- **Independent research paths.** "Market trends in Asia" and "market trends in Europe" can be investigated in parallel with no shared context.
- **Separate components with clean interfaces.** With a well-defined API contract, frontend and backend work can proceed in parallel.
- **Blackbox verification.** A verifier that only runs tests and reports results needs no implementation context.

Each case meets the article's rule that work should be split only when context can be truly isolated. Sofia gives each region its own research agent and has the API contract defined before frontend and backend work run in parallel.